Owen leads a customer success team and wants an analysis of a whole quarter of calls, far more than a quick lookup in one transcript. He is about to connect his meeting notes to Claude and wants to set things up correctly for that kind of job.

For bigger jobs, Claude can hand the work to Fred, the Fireflies AI assistant, which comes with the Fireflies connector. Claude gives Fred a question or a task, and Fred carries out the work itself. Two conditions matter for Owen. First, to use Fred he has to keep the Fred permissions checked when he connects Fireflies to Claude. Second, Fred sessions can use his AI credits, so he should expect that handing work to Fred may draw on them.